**My handler executes every custom tool request the moment it shows up in a Claude Managed Agents stream. The agent asked for it, so I should always run it, correct?**

No. A request arriving is not permission to execute. A custom tool invocation reaches your TypeScript client (beta session API) as an `agent.custom_tool_use` event, with the tool in `event.name` and its arguments in `event.input`. The field that decides whether you run it is `evaluated_permission`:

```typescript
case "agent.custom_tool_use":
  console.log(`Custom tool call: ${event.name}`);
  console.log(`Input: ${JSON.stringify(event.input)}`);
  // evaluated_permission decides whether you run it
  break;
```

With `"allow"`, run the tool and send a `user.custom_tool_result`. With `"ask"`, get a decision, send a `user.tool_confirmation`, and run the tool only if it was approved. A denied call should not be executed.